**Agent and Skill tool calls as `parent_tool_use_id` values in Claude Code**

The Agent tool starts a subagent, and the Skill tool can start a forked skill, meaning a skill that runs in a subagent. When Claude calls either from the main conversation during a `claude -p --output-format stream-json` run, the resulting run's messages carry the ID of that Agent or Skill `tool_use` block in their `parent_tool_use_id` field. These messages arrive while the subagent or forked skill is working, not after it finishes.